`org_claude_code_data_sharing_enabled` and `org_claude_code_data_sharing_disabled` are Claude Compliance API activity types that mark Claude Code data sharing being enabled or disabled for an organization. A second pair, `org_claude_code_desktop_enabled` and `org_claude_code_desktop_disabled`, does the same for Claude Code Desktop. All four are valid values for the `activity_types[]` filter on `GET /v1/compliance/activities`, the endpoint that lists a tenant's activities.